**What to do after `downloads.claude.ai` becomes reachable**

Opening network access is not the final step for a device on which Claude Desktop on third-party (3P) failed to download its VM workspace bundle or Claude CLI binary. The user restarts the app and then retries each failed download. If the error messages still show, your Anthropic representative should receive the errors that the app logged for these downloads. Those errors are part of the diagnostic report, a `.zip` file exported from the affected machine whose contents you should look over before sending.